Sofia, an administrator at a publishing house, keeps a spreadsheet of Claude project IDs collected months ago. After one of those projects was upgraded, she ran her labeling script, but the upgraded project shows no new label.

The cause is the ID in her spreadsheet. Update Project Tags, the Claude Admin API endpoint in beta for eligible Claude Enterprise organizations, writes to the project whose ID appears in `/v1/organizations/apps/projects/{claude_project_id}/tags`. When that ID is an upgraded project's classic ID, the tag stays on the classic project and never reaches the upgraded one. To label the upgraded project, Sofia needs to address that project in the path instead of using the classic ID, so her spreadsheet should be checked for classic IDs of projects that have since been upgraded.